**30-day data retention on the Fable and Mythos 5.1 models**

The 30-day data retention requirement that applied to Claude Fable 5 also applied to Claude Fable 5.1 and Claude Mythos 5.1 when they launched on September 1, 2026. As a result, neither model is available under zero data retention. One exception exists: Anthropic can expressly authorize it. Without that authorization, using `claude-fable-5-1` or `claude-mythos-5-1` means accepting the 30-day retention period.